**`custom_id` for matching Message Batch results**

`custom_id` is the unique identifier given to each request in a Claude Message Batch, and it appears again on that request's result. Always use it to match results with their requests. The Message Batches API can return results in any order, which might differ from the order of the requests when the batch was created.